**Anthropic's advice to ZDR customers about Claude Opus 5.6**

Anthropic's changelog entry on Claude Opus 5.6, dated Dec 21, 2026, gives customers with zero data retention (ZDR) one instruction: "If you have zero data retention (ZDR), check whether you're eligible to keep it before switching." The advice follows from a property of the model, since Claude Opus 5.6 requires data retention by default. The check is meant to come first, ahead of the move to `claude-opus-5-6`.